Agentic work, in unified Claude, means that Claude runs code or works with files and returns finished work for the member to review. Unified Claude combines chat and Claude Cowork, so agentic work can take place in the same conversation as ordinary chat. For example, a Claude Enterprise member points Claude to the quarter's budget and actuals. Claude then runs the variance analysis and drafts the findings as a one-page memo.